**Q: I'd like Claude to ignore what it remembers about me for one conversation, but I want to reread that chat next month. Is incognito the right choice?**

Incognito is the wrong tool here, because an incognito chat isn't saved to your chat history. Start a regular chat instead, open the "+" menu, and turn off "Memory" before you send your first message. In that chat Claude neither uses memory nor adds to it. Unlike an incognito chat, it stays in your chat history, and Claude can still find it when searching past chats from your other conversations. Timing matters: the setting is turned off ahead of the first message.